Linked billing (beta) moves only the bill to the linked Claude Console organization. The third-party app still runs Claude in its own organization. As a result, settings in the linked organization don't apply to these requests, including IP allowlists, encryption keys, and data retention, with zero data retention among them. The connection changes how the usage is billed and nothing more: the terms and data arrangements that apply to the organization's use of Claude in the app stay as they were.